`previous_message_id`, sent inside the `diagnostics` object of a Claude API request, names the earlier response that cache diagnostics should compare the new request against. Cache diagnostics is the feature that explains prompt cache misses. In a multi-turn conversation the value moves forward with every turn. The opening request sends `null`, which opts in when nothing earlier exists, and each request after that sends the `id` of the response immediately before it.

```python
# Anthropic Python SDK argument, first turn (None is sent as null)
diagnostics={"previous_message_id": None}

# Second turn, where r1 is the first response
diagnostics={"previous_message_id": r1.id}
```